Read-only access for an agent doing research and full editing capabilities for an agent doing implementation can coexist in one Claude Code session, because permissions can be set differently for each delegated agent. These agents can also work at the same time, and none of them inherits the conversation history or the skills invoked so far. A fresh start, parallel execution and separate permissions are all properties of Claude Code subagents.